**Q: Where do I paste the OAuth client secret for a Claude for Government connector?**

Neither OAuth option stores one. That is true of **OAuth (members sign in)** and of **OAuth (pre-registered app)**, the two ways to have members sign in individually to a connector's Model Context Protocol (MCP) server. The consequence is firm: if the server's sign-in provider requires a client secret, members can't connect to that server. Even with a pre-registered app, what you copy from the provider is the app's client ID. Confirm whether the provider demands a client secret before you set the connector up.